Brackets or no brackets? The answer depends on where several middleware functions are supplied in the Anthropic Python SDK. At client creation they go inside a list: `Anthropic(middleware=[first, second])`. For per-request use they are separate arguments with no list around them, and they are placed after whatever middleware the client already has. That second form is `client.with_middleware(first, second)`, which returns a copy of the client; leave the copy open, as its HTTP client is shared with the original.